**Q: A teammate says Claude Sonnet 5 is "legacy," so it must already be shut off. Is that right, and how do I check this for our other Claude models?**

Your teammate is mistaken: Claude Sonnet 5 is still available. Its status is Active (legacy), and its retirement is set for not sooner than June 30, 2027. Anthropic does suggest that you consider migrating to Claude Sonnet 5.6, the current Sonnet model.

To check any other model, use the Claude Platform "Model deprecations" page, which lists the lifecycle status and retirement commitments for every Claude model:

https://platform.claude.com/docs/en/about-claude/model-deprecations

Because the page covers all Claude models, you can look up each one your team runs in the same place. The June 30, 2027 date above is the commitment for Claude Sonnet 5 specifically.